`block.type` tells a Python SDK program which kind of content block it holds in a Claude Messages API response. With summarized thinking on, a `"thinking"` block carries the reasoning summary in `block.thinking`, and a `"text"` block carries the answer in `block.text`. The code loops over `response.content` and branches on the type.

```python
client = anthropic.Anthropic()

response = client.messages.create(
    model="claude-opus-5-6",
    max_tokens=16000,
    thinking={"type": "adaptive", "display": "summarized"},
    messages=[{"role": "user", "content": "Which costs less: 3 pens at $4 each or 5 at $2.50 each?"}],
)

for block in response.content:
    match block.type:
        case "thinking":
            print(f"Thinking: {block.thinking}\n")
        case "text":
            print(f"Answer: {block.text}")
```